Priya writes backend services on an Ubuntu laptop. She would like to run two coding tasks side by side, look over each set of changes visually, and see her web app running without juggling four windows.

The Claude desktop app on Linux covers this. Linux support is in beta, and the app contains three parts: Chat, Cowork (the part for longer agentic work), and Claude Code. Claude Code is the one Priya needs. Inside the desktop app, it offers parallel sessions for her two tasks, visual diff review for checking changes, an integrated terminal and editor, and live app preview for watching the app run.

The app requires Ubuntu 22.04 or later or Debian 12 or later, on x86_64 or arm64. After adding Anthropic's apt repository, she installs it with `sudo apt install claude-desktop`.